"Bring a windbreaker, sunglasses, and water." is what `claude-opus-5-6` replies in an example tool loop, after a `tool_result` block has given it a forecast of morning fog, then sun, with 15 mph wind. In the Claude Messages API response, that sentence is the `text` value of a content block of type `text`. The accompanying `stop_reason` of `end_turn` identifies the response as the one that closes the loop.

```json
"content": [{ "type": "text", "text": "Bring a windbreaker, sunglasses, and water." }],
"stop_reason": "end_turn"
```